# Troubleshooting a browser use tool executor

These entries apply to an application that handles calls for the Claude API's browser use tool (`browser_toolset_20260801`) and reports tabs in `browser_state` content blocks.

**A result with `"state_changes": []` is rejected.** An empty array isn't accepted. The field exists to report side effects of the call, namely download events and `tab_opened` entries, so drop it when there are none. When you do send a `tab_opened` entry, it must be for a tab that the call opened and that is still open at completion, and its `tab_id` must also be in `tabs`.

**A `new_tab` result has no state change, or the wrong one.** The block must carry the full tab inventory and exactly one change such as `{"type": "tab_opened", "tab_id": "tab-3"}`. The entry in `tabs` marked `active: true` must have that same `tab_id`.

**The `new_tab` text names a redirect target.** Report the URL at which the tab was opened, for example `about:blank`. The then-current URL belongs in later results.

**Titles reach Claude with extra backslashes.** Your code is escaping them first. The API handles double quotes and backslashes in titles at render time, and it quotes and escapes a download entry's `url`, `path`, and `error` likewise. Stop pre-escaping titles, but keep truncating or dropping suspicious ones, and keep treating download values as untrusted.

**`read_network` or `read_console` returns nothing for a tab that had loaded a page.** These optional members have entries only from the time your automation attached to the tab, so earlier traffic in an already-open tab is absent. Each read also returns only what accumulated since the previous read of that tab.